**We've maintained a Zoom Virtual Agent integration for a while, and links opened through `openURL` act differently from one version to the next. What should replace it?**

The Zoom plugin for Claude, in Anthropic's knowledge-work-plugins repository, addresses this in its Virtual Agent troubleshooting guide under "Deprecated URL Command Usage". It treats `openURL` as a legacy command path, and the symptom it records matches yours: the path behaves unpredictably across versions.

In its place, the guide recommends opening URLs with DOM links, which are ordinary page links carrying `target="_blank"`, or with `window.open`. It pairs these with explicit native navigation handlers, so the migration involves both the web-side link mechanism and handlers on the native side.